**Four empty branches waiting for your file logic (Python)**

Reading a file, swapping text, writing a new file and adding text at a location each need their own code when Claude requests them through the Claude API text editor tool. A Python starting point extracts the command and path from the call, then leaves one branch per operation to fill in:

```python
def handle_editor_tool(tool_call):
    input_params = tool_call.input
    command = input_params.get("command", "")
    file_path = input_params.get("path", "")

    match command:
        case "view":
            pass
        case "str_replace":
            pass
        case "create":
            pass
        case "insert":
            pass
```

The argument is the `tool_use` block that Claude sent for `str_replace_based_edit_tool`, and the skeleton is named `handle_editor_tool`.